An editor at a nonprofit finds "warm and direct" written in the organization's official brand guide. He assumes that this alone settles the matter when generated guidelines describe how the organization sounds.

The confidence scoring guide in Brand Voice, the Tribe AI plugin for Claude Cowork, asks for more at the top level. Voice Attributes, the traits that describe a brand's voice, are rated High only when they appear in the official brand guide and are also demonstrated in templates or calls. They are Medium when they appear in one document type only, or when they are inferred from multiple conversations. They are Low when inferred from a single source or from indirect evidence.

To reach High, the editor's attribute needs both halves: the written statement in the guide, and templates or calls that show it in use.